A test engineer at a retail software vendor is writing mock responses for a tool that modifies Claude API keys. He has one generic "forbidden" case and wonders whether that is enough to reflect what the real service can send.

It would miss a distinction. The Claude API's Update API Key endpoint, `POST /v1/organizations/api_keys/{api_key_id}`, lists two specific error codes that arrive with HTTP status 403: `api_key_requester_unconfirmed` and `sandbox_egress_restricted`. Each appears as the value of `error.details.error_code` in the response body. He therefore writes two mocks, both with status 403, one for each code, and asserts that the tool reports the code it found. The endpoint's other two listed codes, `org_api_key_limit_exceeded` and `workspace_api_key_limit_exceeded`, use status 400 and belong in separate tests. The Claude API's general HTTP errors remain possible on this endpoint as well.